The volunteer coordinator at a seed library, Desmond, mails packets to members who wrote their addresses on paper sign-up sheets. Some entries have odd abbreviations, and members keep asking where their parcels are, which is hard to answer because different delivery companies carry them.

Two functions of the Shippo plugin for Claude fit this. First, it validates and standardizes addresses: validating means checking an address, and standardizing means putting it into a consistent form. Desmond can ask to confirm an address before he ships. Second, Shippo tracks packages across carriers, the companies that deliver them, so he can ask to check a delivery status in the same conversation. According to its Claude marketplace listing, Shippo connects to USPS, UPS, FedEx, DHL, and 40+ carriers.